During a load test of a tutoring service, Kenji opened forty student conversations at once. The process list filled with near-identical entries, and files written for different students all landed in the same folder.

Both observations are default behavior in the Claude Agent SDK. Concurrency maps one to one onto processes: N concurrent sessions take N `claude` CLI subprocesses, so forty sessions mean forty of them. Each subprocess has its own process tree and its own transcript file.

The working directory is the part they share. By default, every subprocess inherits the working directory of the application that launched it, which explains the mixed-up files. Kenji should plan capacity around one subprocess per concurrent session, and he can pass a distinct `cwd` in the options of each session's `query()` call to separate the directories.